ESG analysts, portfolio managers and compliance teams who are preparing for the SFDR 2.0 regulatory transition ahead of the publication of final rules are the stated audience for one plugin in the Claude marketplace. SFDR 2.0 is the European Commission's proposed framework under which investment funds may be classified. The plugin is Clarity AI, and the description of it as ideal for those users is a claim made in its own listing.